Ticket-sale mornings send a flood of fan questions to a concert venue's help assistant, which handles the peak comfortably on Claude Opus 5. Its developer assumes that the same headroom will be there after pointing the assistant at Claude Fable 5.2.

Switching the model ID is one line in Python:

```python
model = "claude-opus-5"  # Before
model = "claude-fable-5-2"  # After
```

The headroom is a different question. Claude Fable 5.2 has its own rate limit, separate from the one for Claude Opus 5, and its token limits are lower at each tier. A volume that fit under the Claude Opus 5 limit may exceed the Claude Fable 5.2 limit on the same tier. The developer should look up the organization's rate limits for Claude Fable 5.2 and compare them with the venue's busiest morning before any production traffic moves.